**Q: I keep hearing about MCP and I'm new to it. Will the Claude Academy course for Google Cloud show me the client side too, or only how to define tools?**

Both are included. MCP stands for Model Context Protocol, and the Claude Academy course "Claude on Google Cloud" has a module of that name. It opens with "Introducing MCP", then covers MCP clients, project setup, defining tools with MCP and the server inspector. Client work continues in "Implementing a client". Later lessons deal with defining resources, accessing resources, defining prompts and prompts in the client. An MCP review and the "Quiz on Model Context Protocol" finish the module.